Impressed by how a colleague sped up the first reply of a voice app, a developer at a public library wants the same startup trick for a nightly job that catalogues donated books.

The trick is pre-warming the Claude API prompt cache: a `max_tokens: 0` request writes the shared prefix early. It trades a cache-write charge now for a lower time to first token on the next real request. It pays off only when all three conditions hold:

1. First-request latency is visible to users, as in chat, voice or interactive products, not background jobs.
2. The shared prefix is large enough that a cold write is noticeably slow.
3. A moment exists before traffic to fire it: app startup, worker boot, post-deploy or the start of a scheduled window.

The cataloguing job fails the first condition, so it should skip the pre-warm.